Dropping the affected thinking blocks is the way to cope with a remote MCP server's tool changes when a platform cannot pin the tool list. The need arises because Claude Opus 5.6, Claude Sonnet 5.6, Claude Fable 5.2 and Claude Mythos 5.2 count such a change as a history edit, and the following request can return a 400. Where the beta MCP connector runs without `mcp-client-2026-09-15`, multi-turn code sends beta `thinking-binding-controls-2026-08-01`, if the platform offers it, and sets `thinking.block_binding.prefix_mismatch_behavior: "drop_block"`.